**Worked example: from a description to a published app with the Lovable plugin**

This example follows a user who wants a project tracker and works in Claude Code with the Lovable plugin, which connects to Lovable's AI-powered app builder. No API keys need to be set up beforehand, because the plugin bundles the official Lovable MCP server, a remote tool server that uses OAuth 2.1.

**Step 1: Create the project.** The user runs `/lovable:build` and describes the app: "build me a project tracker with a Kanban board". This command creates a new Lovable project from the description and monitors the build. The plugin's built-in safety prompts ask the user to confirm before build credits are spent. Deploying to a public URL is an optional part of `/lovable:build`, and here the user holds off.

**Step 2: Request a change.** With the project in place, the user runs `/lovable:iterate` and asks, "add dark mode to my project". The command sends that change request to the existing project and shows unified diffs, a format that lists removed and added lines together, for review. From there the user can keep refining or publish.

**Step 3: Publish.** A slash command is not required for this. The user can write "deploy my Lovable project" in ordinary language, and the plugin's tools handle it. Publishing to a public URL triggers another confirmation.

**Step 4: Check the database.** A plain request works here too: "check the database status for my app". If the user went on to run any write or schema-altering SQL, the plugin would ask for confirmation before executing it.